How many times an agent called a given tool, and how long each call took, is recorded per task in the Claude Cookbook's "Tool evaluation" recipe (September 2025). Four calculator calls in the sample quadratic equation task produced a `count` of 4 and four entries in `durations`, nested under the tool's name:

```json
{
  "calculator": {
    "count": 4,
    "durations": [
      0.0001506805419921875,
      9.179115295410156e-05,
      0.000102996826171875,
      9.870529174804688e-05
    ]
  }
}
```

This JSON object appears in the evaluation report as the Tool Calls field of the task entry.